The Owner role and the Primary Owner role in a Claude organization are the roles that can connect a GitHub Enterprise Server (GHES) instance to Claude Code. Holding one of them is not sufficient alone: the same person also needs permission to create GitHub Apps on the GHES instance. The connection is made once and is available on Team and Enterprise plans.